**Canvas API and Raw Data Pipe**

The Canvas API and the Raw Data Pipe are the two video rendering paths of the Zoom Video SDK for Windows, as described by the Zoom plugin's `video-sdk/windows` skill. With the Canvas API, the SDK renders video to the application's HWND (its window handle), and the skill marks this path as recommended. With the Raw Data Pipe, the application receives YUV video frames, and the skill marks this path as advanced. The comparison is in `concepts/canvas-vs-raw-data.md`.